**Retrying a refusal on the fallback model without paying for the cache miss**

When a beta Messages API request gets refused and I resend it to the fallback model, I take a cache-miss cost. Any way around that?

**Answer:** Check the refusal's `stop_details` for `fallback_credit_token`. This is an opaque code that refunds the cache-miss cost when you retry the refused request on the fallback model. To redeem it, copy the value into the retry request under the same name, `fallback_credit_token`. You have a short window, because the token expires 5 minutes after the refusal. Not every refusal comes with one: the field is `null` when the model that refused isn't eligible for a fallback credit. The retry also has to use the same workspace and platform as the refused request, or it returns a 400.